# Image tools for Claude Sonnet 5.5, and dispatching their calls

Dense charts and technical drawings pack meaning into small regions. Claude Sonnet 5.5 reads both markedly more accurately when the application lets it crop the image, zoom in, or run code on it.

How much these tools contribute depends on the input and on effort, the setting that controls how much the model thinks. Charts benefit at every effort level. Technical drawings benefit only at `high` and above, with the largest gains at `xhigh` and `max`. For charts, tools are also the better investment than extra thinking: in testing, Claude Sonnet 5.5 at `high` effort with tools was more accurate than it was at `max` effort without them, and it cost a fraction as much.

Tools need a harness, the application code that executes each call. Claude Sonnet 5.5 occasionally gets the letter case of a declared tool wrong, asking for `bash` when the tool is `Bash`, or it supplies a known parameter under a slightly altered name. Neither slip should end the run. This Python helper, which is plain application code, resolves names leniently:

```python
def resolve_tool(requested, declared_names):
    if requested in declared_names:
        return requested
    matches = [n for n in declared_names if n.lower() == requested.lower()]
    return matches[0] if len(matches) == 1 else None
```

With a tool declared as `Crop`, a request for `crop` resolves to one candidate and can simply be executed. Accepting an unambiguous match is one of two sound responses. The other is to send back a `tool_result` block with `is_error: true` whose text spells out the exact name expected. Claude Sonnet 5.5 usually fixes the call on its next turn.